**Progress lines mixed into the results**

Chiamaka runs sample analyses in a biology lab, and the script in her skill prints JSON results. It also prints lines like "Loading file 3 of 12" and occasional warnings into the same stream, so the combined output no longer parses. She has considered deleting the messages, though they help when a run goes wrong.

Scripts bundled in Agent Skills should separate data from diagnostics. Structured data goes to stdout (standard output). Progress messages, warnings and other diagnostics go to stderr (standard error). The agent can then capture clean, parseable output and still reach the diagnostic information when it needs it.

Chiamaka keeps her messages and redirects them to stderr, leaving only JSON on stdout. She can also put progress behind a flag and list it in `--help`:

```
  --verbose          Print progress to stderr
```